**Lab exercise: watch Claude API spans move into your own trace (Python)**

You need an OpenTelemetry destination, which is the OTLP endpoint and credentials that the Claude API uses to deliver spans. You also need an existing Managed Agents session and an application that sends its own spans to the same observability platform.

*Part 1: the default.* In the Claude Console, pick a workspace that the destination covers and send a Messages API request in playground. Open your observability platform and filter on `service.name` = `claude-platform`. The request's spans are there, in a trace of their own. API spans stay apart from application traces until a request carries trace context in the W3C `traceparent` header, which the API reads on every request.

*Part 2: the connection.* Set up SDK tracing in your application, then run this with `session` referring to a session in a covered workspace. The call is in the SDK's `beta` namespace.

```python
import anthropic
from opentelemetry import trace

client = anthropic.Anthropic()
tracer = trace.get_tracer("my-service")

with tracer.start_as_current_span("summarize_issues"):
    client.beta.sessions.events.send(
        session.id,
        events=[
            {
                "type": "user.message",
                "content": [{"type": "text", "text": "Summarize the open issues"}],
            },
        ],
    )
```

*Expected result.* One trace has three levels. `summarize_issues` is outermost, the SDK span is inside it, and the API span is inside the SDK span.

*If the result differs.* Confirm that all three kinds of span reach the same observability platform, since it can only show them as one trace when it has all of them. Then check the propagator, the component that writes trace context into outgoing requests. The SDK produces `traceparent` with whichever propagator your application uses, so an application on B3 or another non-W3C format has to add the W3C trace context propagator as well.